After a dependency change in the Anthropic SDK for Java, two steps follow: the lockfiles are regenerated, and the updated `gradle.lockfile`s are committed together with the change. Each `gradle.lockfile` records a module's resolved dependency graph, and the build fails when lock state does not match. The anthropics/anthropic-sdk-java repository provides this script for the regeneration:

```sh
$ ./scripts/lock
```